Three things are off together once the HIPAA configuration is applied to Claude Code (local mode) and Claude Cowork (local mode) on a HIPAA-ready Claude Enterprise plan: the organization plugin marketplace, the skills bundled with Claude Code, and the skills in a member's Claude account, whether the member uploaded them or the organization provided them. Each sits outside Anthropic's Business Associate Agreement (BAA). An Owner who wants members to have them opens the "Policy" tab of Organization settings > Plugins & skills and turns on the setting called Skills.